The `400` error message from the Admin API `desktop_config` endpoint, which manages the Claude Desktop Enterprise Admin Console configuration, identifies two things: the field that caused the refusal and the rule that the field broke. An example:

```
config.inference.baseUrl: must not embed credentials in the URL
```

Here `config.inference.baseUrl` is the field, and the text after the colon is the rule. To see this message with curl, use `--fail-with-body`, which needs curl 7.76 or later. The `--fail` option for older versions discards the error message.